A design studio lead has eight people whose Claude usage swings from month to month. One person spends heavily during a launch while the others barely use it, and she wants the team to share one pot of money.

On a Claude Enterprise plan, the feature that fits is a pooled group budget, which is in beta. It gives a group one shared monthly amount that all of its members draw from. A group spend limit works differently: it applies to each member separately, so all eight designers get the same monthly limit.

The pooled budget does not replace individual limits. It sits on top of each user's own monthly spend limit. An Owner, a Primary Owner, or a custom role with the Billing permission set to "Can manage" sets it in Organization settings > Usage.